A spare KMS key lives in the shared-services account of a vending-machine operator, in another region, and a developer would like to reuse it for the new bucket that will receive Claude safety data from the restocking assistant.

That key doesn't match what the setup file for Enterprise Frontier Safeguards (EFS, in beta) customer-owned storage creates. The file makes a single-region KMS key with rotation on, located in the same AWS account and the same region as the bucket. It then sets the bucket's default encryption to that key, referring to it by its key ARN, and turns S3 Bucket Key on.

Running the CloudFormation or Terraform file from the Claude Console produces the key and these settings together. If she builds the resources another way, they have to match the file: same account, same region, single-region, rotation on, key ARN.